**Reconciling a Claude batch against the invoice**

*Finance question from a non-engineer: we submitted a large job through the Message Batches API. Do we pay for each item we sent in, whatever became of it?*

No. After a Message Batch (a group of Messages requests processed asynchronously) has ended, each request in it holds a result, and that result has one of four types:

- `succeeded`: the request worked and the result includes the message.
- `errored`: the request hit an error and produced no message.
- `canceled`: the user canceled the batch before this request went to the model.
- `expired`: the batch hit its 24-hour expiration before this request went to the model.

Three of these, `errored`, `canceled` and `expired`, come with no charge. Ask your engineers for the count of each type when you compare the job with the bill.